Who chose a supplier, when they chose, which bids they could see, which suppliers had not responded, and whether they followed the recommendation: Claude for Manufacturing captures these five items for each supplier decision. A buyer who goes against the recommendation gets no argument, and the decision is simply recorded. The items make up the selection record of the `supplier-quote-request` skill, whose shape the plugin lays out in the file `contracts/supplier-bid.md`.